**Q: I'm new to Claude on Microsoft Foundry. Can I hook up a remote MCP server there, and can I do it with Managed Agents like I saw for the Claude API?**

You can connect remote Model Context Protocol servers on Microsoft Foundry using the MCP connector. It is in beta there, covers all models, and works through the Messages API, where each request passes `mcp_servers` and a matching `mcp_toolset` in `tools`.

Managed Agents is a different matter. The connector's availability for Foundry names the Messages API and lists no Managed Agents support. The Managed Agents route is listed for the Claude API, Claude Platform on AWS, and Claude Models on Google Cloud (Anthropic managed). For a Foundry build, plan around Messages API requests.